Skills are part of how each agent in anthropics/commerce-agents is defined, along with its prompt, tool contracts and gates. Directories with a `SKILL.md` file have to be loaded, and a prompt index has to be rendered. Both steps are handled in the package that the shopping and merchant agents share, `commerce_common`, whose `skills.py` module provides them under the name `SkillRegistry`.